A software vendor wants to pre-check its Claude Enterprise plugin repository on every pull request, across dozens of branches. The engineer has an Enterprise Admin API key carrying only `read:org_audit`, and the calls don't go through.

The checks are the Plugins API's marketplace validation endpoints, `validate_repository` and `validate_archive` under `/v1/organizations/plugin_marketplaces/`, available to Claude Enterprise organizations only. They need `read:plugins` or `write:plugins`. A key holding only `read:org_audit` or `read:compliance_org_data` cannot call them. Since `read:plugins` is enough, the CI key needs no write access.

Volume matters as well. Each validation counts as a read, and the two endpoints additionally share a cap of 10 validations a minute per organization. Switching between them doesn't add capacity, so the pipeline should queue its runs. Validations record nothing on the Activity Feed, so frequent checks add no entries there.